A support operations manager opens the prompt that decides which specialist agent handles a request and finds instructions that contradict each other. He needs to know whether to untangle them before a redesign.

The same problem appears in the support-desk example plan in Anthropic's single-agent-loop-kit repository, from an audit dated 2026-10-08. The sample router's team rules in `router.md` conflicted in two places. Line 17 put orders first while line 18 put shipping first for timing. Line 19 put returns first even when the customer asked about something else, which worked against mixed requests.

The plan did not pick a winner. It listed the conflict among its open questions for owners and asked "Which wins?" It added that most of the conflict disappears once there is no routing, which is where folding subagents into a single loop leads.